**I've had my own `/ship` skill in Claude Code for a long time, and now it doesn't load. Did I break something?**

Probably not. Claude Code has built-in `/ship` and `/steward` commands: `/ship` opens a pull request or merge request and keeps working on it from your session, and `/steward` starts that follow-up work, called a watch, on a pull request that's already open. These built-in commands reserve names such as `ship`, `ship-local`, and `steward`. A custom skill or command that uses one of those names can fail to load, and Claude Code prints a message about it, for example a line that starts `to use your /ship`. Read the exact wording, because it decides the fix. Renaming your skill and restarting Claude Code is one way out.